**Why doesn't my connector's request reach the MCP tunnel proxy?**

*I pointed a new Claude Enterprise connector at a new subdomain on our MCP tunnel. We run Docker Compose. The request doesn't seem to get to the proxy. What did I miss?*

Check the subdomain first, because a request for a name the tunnel doesn't know never arrives at the proxy. The subdomain in the connector URL has to match a route, and it has to do so in each install, so inspect all of them if you run several.

Docker Compose adds one more requirement: the name must also appear under `servers` in `config/tunnel-client.yaml`. When you find a mismatch, either fix the connector URL or add the missing route.